**Comparison: The tools in NBIM's AI deployment and what each was for**

Norwegian Bank Investment Management (NBIM), manager of Norway's sovereign wealth fund, partnered with Anthropic and AWS to deploy Claude across its whole organization, aiming for 20% efficiency gains across all operations. Several components made up the deployment, and Anthropic's financial services guide to building autonomous AI agents describes a role for each.

| Component | Role at NBIM |
|---|---|
| Claude for Enterprise | It was deployed to all 700 employees across laptops, phones and tablets. |
| Custom API integrations | They run alongside Claude for Enterprise, and together the two support work from investment analysis to administrative tasks. |
| Custom MCP (Model Context Protocol) integrations | They connected Claude to internal data sources, including NBIM's Snowflake data warehouse. |
| Cursor | It served as a complementary tool for developers. |
| Microsoft Copilot | It served as a complementary tool for Office tasks. |

The first three rows concern Claude, while the last two cover tools that NBIM used beside it for a particular group or kind of task. All of them belonged to a multi-layered AI strategy with two centers, organizational change management and technical integration.

Claude's use was broad. According to the guide, employees across NBIM applied it to everything from complex financial analysis to coding and personal productivity. The guide also reports that workflows were transformed, so that analysts covered more companies, analyzed them more often and raised the quality of their work.